**Q: If a programmatic tool calling script pulls huge tool results, do I pay tokens in proportion to all of that data?**

No. Under programmatic tool calling (PTC) on the Claude API, token cost scales with the script's final output, not with the intermediate results. PTC is the approach where Claude writes a script that calls tools as functions inside the code execution container.

Tool results go to that script, which handles them with ordinary control flow: loops, filters and branches. Only the final output returns to Claude. For example, a script could loop over a long list of orders, filter it down to a few matches and output just those. Claude would see the few matches and never the full list.